**PHP classes for Claude async tools**

`Anthropic\Messages\WaitTool20261101` is the PHP SDK class that declares the wait tool, which Claude calls on the Messages API when it has nothing to do until a slow tool reports back. Its `with` method takes `maxWaitSeconds`. `Anthropic\Messages\ToolResultBlockParam\Status` supplies `Status::RUNNING`, passed as the named argument `status` in `ToolResultBlockParam::with(...)`. The client's retry count lives in `requestOptions` under `maxRetries`.

```php
new Client(requestOptions: ['maxRetries' => 10])

WaitTool20261101::with(maxWaitSeconds: 600)

// argument inside ToolResultBlockParam::with(...)
status: Status::RUNNING
```